The ID assigned to a newly created todo shows up in the output of the `TaskCreate` tool, not in its input. In a Python Agent SDK session that has the task-tracking tools, that output is a plain dict with a single `task` object:

```python
{"task": {"id": ..., "subject": ..., "description": ...}}
```

To get at it, an application finds the `UserMessage` whose content includes the matching `ToolResultBlock`, takes the `task` entry from the message's structured output and reads `task["id"]`. The attribute that holds the dict belongs to the message rather than the block, and it is `message.tool_use_result`.